Does faster output from Claude mean a less capable model? A team running Claude Mythos 5.2 might worry that asking for more speed swaps in something weaker. On Claude Platform it does not: what gets faster is the inference configuration, while the model, its intelligence and its capabilities are unchanged. The feature that works this way is fast mode, a premium-priced option requested in the Messages API with `speed: "fast"` on supported models.